The point where a setup script fails on a new self-hosted Claude Managed Agents server can tell you which feature is still off. A failure while saving an agent that names an MCP server points to the MCP servers feature. Trouble creating a session with a `github_repository` resource points to Git repositories. A blocked `environment_variable` credential points to environment variable credentials. Enable the matching server setting, since each operation stays blocked until then.